# Troubleshooting Claude Code sandboxes

**Claude Code will not start with `--dangerously-skip-permissions` in my container.**
Check which user runs the process. On Linux and macOS, Claude Code refuses this flag, which lets Claude act without asking first, when it runs as root. Switch the container to a non-root user. The same fix applies in a VM or under the sandbox runtime, the beta research preview package that isolates the whole Claude Code process.

**The Bash sandbox is on, yet a hook or an MCP server touched something outside it.**
This is expected. The built-in sandboxed Bash tool covers Bash, PowerShell, and Monitor tool commands plus their child processes. Hooks, MCP servers, and the built-in file tools are not within its reach and run directly on your host. That narrow scope comes with easy setup: no Docker, minimal effort on macOS, and low effort on Linux and WSL2. To restrict those other components, move the entire Claude Code process into the sandbox runtime, a container, or a VM.

**I cannot get the sandboxed Bash tool working on Windows.**
Native Windows hosts are not supported by it. You can run the Bash sandbox inside WSL2, or you can isolate Claude Code with a container or VM.

**Files that Claude reads are still sent to the API although the session is sandboxed.**
A sandbox has no effect on model input. Your prompts and the files Claude reads go to the Anthropic API, or to whichever provider you configured, in sandboxed and unsandboxed sessions alike.